Finding the behavior to fix in a Claude-powered app starts from a comparison: the train cases scoring worst on the target metric are read next to a couple scoring best. Scores and transcripts are both needed for it. In eval hill-climbing, the analyzer subagent gets the scores from each case's full `grade` dict, found in the train-split rows of `results.jsonl`, and reads the corresponding transcripts alongside them.